**Q: A teammate wants to make our Claude system prompt longer to save money. That sounds backwards to me. Is there any logic to it?**

There can be, when two conditions hold: you reuse the prompt often, and it sits slightly below the model's minimum cacheable length for prompt caching. Under that minimum, the Claude API doesn't cache the prompt at all, so every request pays the regular input price for it.

Suppose you send a 950-token prompt to Claude Sonnet 4.6 on the Claude API, where the minimum is 1,024 tokens. Expanding it to reach 1,024 makes it cacheable. Cache reads are much cheaper than uncached input tokens, so the longer version can end up costing less in total. Savings aren't guaranteed, and the read price varies by model, so check the rate for yours.